Panther's single-tenant deployment on Amazon Bedrock gives each customer a set of benefits listed in Anthropic's case study of the cloud security monitoring company. Customers get complete data isolation within their own Amazon Web Services (AWS) environment and direct integration with their existing AWS security tools and services. They also have granular control over data handling for compliance requirements, along with secure proxy access to Claude's capabilities without exposing sensitive data.